**Plugin marketplaces: the deciding policy (Enterprise Admin Console)**

**Plugin marketplaces** in a per-group permission policy gives that group its own marketplaces for Claude Desktop 3P. When a user has several policies in the Enterprise Admin Console, the highest-ranked one that sets **Plugin marketplaces** decides whether the user also gets marketplaces from other policies and from the organization-wide list. If the **Also include the organization’s marketplaces** checkbox is cleared in that policy, the user gets only the marketplaces that this policy lists.